When a base model can't perform a task, or performs it only inconsistently, an Agent Skill can supply Claude with techniques and patterns that give better results than a prompt would on its own. Anthropic's document creation skills work this way. In its March 2026 post on skill-creator, Anthropic said skills generally divide into two categories, and it called this one capability uplift skills.